**Q: Coming from plain `curl` scripts to an Anthropic SDK. Which failures will it retry for me, and how many times?**

The Anthropic SDKs retry two groups of Claude API responses with no code from you: 429 (`rate_limit_error`) and 5xx errors such as 500 and 529. They use exponential backoff, so the delay grows between attempts. The number of retries is governed by `max_retries`, whose default is 2.

One kind of 429 is not cured by this. If your organization has reached its usage tier's monthly spend cap, retries keep failing until access resumes. That response has no `retry-after` header, and on the Messages API its `error.details.error_code` is `enforced_spend_limit_reached`.